PMCS, the Prediction Market Classification System, is the scheme under which Lukka Prediction Markets Data MCP classifies events. It is a hierarchy that starts at category, passes through supersector, macrosector and midsector, and ends at subsector. With PMCS, users of this Claude marketplace connector can navigate by subject matter rather than by tags specific to one venue.